Startups that are working through questions such as evals or how to keep costs in check are the audience for a monthly live program from Anthropic. The Anthropic team, joined by partners, picks one such topic every month and examines it in depth. These sessions are intended for Claude Startups members, and the series that collects them is called Claude Startup Webinars.